**Which Claude tools follow the `tool_use` and `tool_result` loop**

The loop in which your application reads a `tool_use` block from a Claude Messages API response, executes the tool itself, and sends back a `tool_result` block describes only one of the API's two tool types, known as client tools. Don't assume that the web search tool works that way. It belongs to the other type, server tools, where behavior varies from tool to tool and has to be learned for each one separately.